An independent investment newsletter writer spends her mornings switching between a chat with Claude and a browser full of finance sites, copying share prices and company figures back and forth. She wonders whether Claude can get at market information without her pasting it in.

Financial Datasets is a plugin listed in the Claude marketplace, and its tagline is "Access stock market data". The listing is at claude.com/marketplace/plugins/financial-datasets. To use it, she opens that page and selects "Add to Claude", which opens in a new tab. According to the listing, the plugin gives Claude access to structured, real-time stock market data for 27,000+ active and delisted U.S. tickers, the kind of material she had been gathering by hand.